OpenTelemetry destination settings on Claude Platform include the destination's name, endpoint URLs, and request headers. They are encrypted with Anthropic's key, and setting up customer-managed encryption keys (CMEK) doesn't change that. The values of the request headers are write-only, meaning that API responses never return them.